**When would the backup model's ID show up at the very top of a stream?**

*I thought a model switch always came later, after some text.*

A switch partway through is only one possibility with server-side fallback, the Claude API beta (header `server-side-fallback-2026-07-01`) that retries a refused request on another model inside the same call. The opening `message_start` event can name either model, and it already carries the fallback model's ID in two situations:

1. The refusal happened before any output was produced.
2. Sticky routing applies to the request.

For that reason, take the starting model from `message_start` (`event.message.model` in the Python SDK) instead of copying the `model` value you sent. Then keep updating it from `to.model` at each `fallback` block that follows.